`InputRequiredResult`, which a Model Context Protocol (MCP) 2026-07-28 server returns when it needs additional input, may hold `inputRequests` and `requestState` in the same object. The example here has `resultType` set to `"input_required"`, one `elicitation/create` request, one `sampling/createMessage` request and a state string:

```json
{
  "resultType": "input_required",
  "inputRequests": {
    "github_login": {
      "method": "elicitation/create",
      "params": {
        "message": "Please provide your GitHub username",
        "requestedSchema": {
          "type": "object",
          "properties": {"name": {"type": "string"}},
          "required": ["name"]
        }
      }
    },
    "capital_of_france": {
      "method": "sampling/createMessage",
      "params": {
        "messages": [
          {"role": "user", "content": {"type": "text", "text": "What is the capital of France?"}}
        ],
        "maxTokens": 100
      }
    }
  },
  "requestState": "eyJsb2NhdGlvbiI6Ik5ldyBZb3JrIn0"
}
```